**Two agents, one starting program: how much each must add**

Both agents below use async tools on the Claude Messages API, where a slow tool call gets a `"running"` result first and its outcome later. Both start from a program in the docs tutorial "Build an async tool loop". Those programs omit what the sample Python async tool loop omits: progress updates, user messages after the first, recovery once the SDK's retries fail, the cases for server tools, the MCP connector and programmatic tool calling, and settings such as `thinking` and `fallbacks`.

| | Lint-and-test helper | Video rendering agent |
| --- | --- | --- |
| Slow call | A four-minute test run | A render that is costly to restart |
| Tools | Custom tools only | Custom tools and a server tool |
| If the API stays unreachable | Run it again later | The render must survive |

*The helper* can accept the default behavior. In the sample Python loop, a request is retried up to 10 times, usually within a minute and for longer if the API says how long to wait. After a final failure, or an error that the SDK doesn't retry, the loop ends and the `finally` block stops the tests. Losing one run is tolerable here.

*The rendering agent* needs more. It catches overload and connection errors and resends the request while calls are running, with a delay and a limit. A retry loop around the Anthropic SDK is usually advised against, but keeping running work alive is the recognized exception. Its server tool also calls for the extra cases that apply to requests with server tools, which it has to add itself.